**bioRxiv and medRxiv, the servers behind Claude's bioRxiv connector**

bioRxiv and medRxiv are the two preprint servers that Claude reaches through its bioRxiv connector. Both are operated by openRxiv and let scientists share unpublished manuscripts rapidly. bioRxiv focuses on basic research across more than 25 life science disciplines and hosts over 310,000 preprints. medRxiv specializes in clinical and health research. Despite its name, the bioRxiv connector gives Claude access to both.